**Which knob actually controls cost on Claude Sonnet 5.6? I keep looking for a thinking on/off switch.**

Use effort. Adaptive thinking is always on for Claude Sonnet 5.6, so the effort parameter is your main control over how much the model thinks and what each request costs. In the Messages API you set it as `output_config.effort`, and higher levels spend more tokens for more capability. In Python:

```python
client = anthropic.Anthropic()

response = client.messages.create(
    model="claude-sonnet-5-6",
    max_tokens=4096,
    messages=[{"role": "user", "content": "Summarize the pros and cons of event sourcing"}],
    output_config={"effort": "medium"},
)
```

If a conversation is already running and you want a different level partway through, use per-message effort. It changes the level while keeping the prompt cache, and it's available on supported platforms.